The person who leads a Model Context Protocol (MCP) release cycle as primary normally served as secondary in the cycle before, and a new secondary is picked by the Core Maintainers ahead of planning for the next release. If either person can no longer serve, the usual self-nomination and Core Maintainer vote produces a replacement, and the changed assignments go on record. This is the release manager rotation defined by SEP-3398 (Release Cycle Updates), accepted 2026-10-14.